Adoption listings at an animal shelter still open with the old greeting. The developer fixed the bio-writing helper yesterday, producing version 2, yet the lead agent's output is unchanged.

In Claude Managed Agents (beta), a lead agent stays pinned to the subagent versions resolved when it was created or when an update last sent its list. Editing the subagent's definition alone leaves that pin where it is. The fix is a second step: update the lead agent so that `subagents.predefined_agents` references the newer version.

```json
{
  "multiagent": {
    "type": "multiagent_20261001",
    "subagents": {
      "type": "enabled",
      "predefined_agents": [
        { "type": "agent", "id": "agent_01Lm4cV8yQ2tNs7XbKdR5h", "version": 2 }
      ]
    }
  }
}
```

The update has to send the list; one that omits it keeps the versions already pinned. An entry sent without `version` resolves to the latest version at that update. Amazon Bedrock doesn't support the `multiagent_20261001` type.